Ten tools sit beside the platform-named ones, such as `meta_ads` and `klaviyo`, in the tool list of a paid media plugin on the Claude marketplace:

- `audit_conversion_tracking`
- `get_campaign_performance`
- `get_connections_status`
- `get_meta_campaign_performance`
- `get_tool_schema`
- `get_usage_status`
- `monitoring_and_reporting`
- `search_tools`
- `start_here`
- `switch_primary_account`

The plugin that includes them is the Adspirer Ads & Performance Marketing Agent, described in its listing as a performance marketing and paid media agent.